**Request projects for EFS customers who hold their own key and bucket**

Projects that send Messages API requests follow particular rules when an Enterprise Frontier Safeguards (EFS, in beta) end customer on Claude Models on Google Cloud (Google managed) holds their own key and bucket. The platform does not use the project where it saved its own bucket, and asks its account team to set up the sending projects. Those projects must have no EFS bucket set, and no other organization can use them for EFS. Otherwise requests might fail, or the customer's data might never reach their bucket.